**Q: In the Claude app, flagged messages switch models automatically. I'm moving the workflow to the Claude API with Sonnet 5.6, so I get that for free, correct?**

That assumption doesn't carry over. In the Claude apps and Claude Code, automatic model switching is on by default for Claude Sonnet 5.6 and Claude Sonnet 5.5. On the Claude API it is not active by default. A fallback, meaning a re-run of the flagged request on another model, happens on the API only after you take two steps: opt into fallbacks and configure them. Until you have done so, a flagged request to Sonnet 5.6 or Sonnet 5.5 comes back as a 200 response with a stop reason. Anthropic's developer documentation covers the setup.